`usage.service_tier`, `usage.inference_geo` and `usage.speed` come from `message_start` in a Claude API stream under server-side fallback, the beta that retries refused requests on another model. They describe the attempt that opened the stream. After a refusal partway through, `message_start` names the requested model, so the answering model is read elsewhere: from `to.model` on the last `fallback` block, or from the `fallback_message` entry of `usage.iterations` in the final `message_delta`.